Fatima, a privacy attorney, is checking a state's response deadline, and her firm's research database returns almost nothing. She worries an assistant might quietly fill in an answer from memory.

The "No silent supplement" rule in the dsar-response skill of Anthropic's privacy-legal plugin (claude-for-legal repository) forbids that. If the configured legal research tool returns few or no results on a jurisdiction's rights, exemptions or deadlines, Claude is told to report what was found and stop, without drawing on web search or model knowledge unless it asks first. It offers four options: broaden the query, try a different research tool, search the web with results tagged `[web search — verify]` that should be checked against a primary source before relying, or flag as unverified and stop. A lawyer decides whether to accept lower-confidence sources, so Fatima chooses.